**Will a smaller Claude model know on its own when to ask a bigger one for help, or do I have to tell it?**

One measurement suggests telling it. On October 7, 2026, Anthropic ran the 198-question GPQA Diamond set with Claude Haiku 5.5 and Claude Sonnet 5.5 as executors (the models doing the task) and Claude Opus 5.5 available through the advisor tool. No prompt asked for consultations, and neither executor called the advisor on any question. The pairings finished 0.5 points (Claude Haiku 5.5) and 1.0 points (Claude Sonnet 5.5) above the executor alone, and both gaps were within run-to-run noise. In that test, adding the advisor tool was not enough to get it used.